**I opened the tab list in Claude Docs from the doc tabs button. Which keys work in there?**

These keys work in the list of doc tabs (the tabs inside a doc) when you open it from the doc tabs button:

- Down arrow or Up arrow moves to the next or previous doc tab or heading.
- Home jumps to the first item, and End jumps to the last.
- Right arrow shows the rows under a doc tab, and Left arrow hides them. Those rows are its subtabs, plus any headings listed under the doc tab you're on.
- Return (Enter on Windows) or Space opens the doc tab and moves you into it. On a heading, it moves you to that heading in the text.
- Escape closes the list.